**My Claude message box has Chat and Cowork, and in Chat there's no Permission mode anywhere. What decides whether Claude asks before editing my Google Calendar?**

The connector's **Tool permissions** decide it. When the message box shows **Chat** and **Cowork**, a conversation started in **Chat** has no **Permission mode** setting, so nothing is missing. Claude follows the Google Calendar connector's **Tool permissions** in that conversation.

To review them, go to https://claude.ai/customize/connectors/yours, select **Google Calendar**, and find **Tool permissions**. Tools that make changes start at **Needs approval**. **Always allow** lets Claude use a tool without asking, and **Blocked** turns it off.